Commit credit lines in Claude Code changed twice in early December 2025. Version 2.0.60, dated December 6, 2025, put the name of the model into the "Co-Authored-By" commit message. Customizing commit and pull request bylines followed in version 2.0.62, dated December 9, 2025, through a new setting called `attribution`. With that release, `includeCoAuthoredBy` became deprecated.